An incident-response tool at a payments startup knows the Slack ID of one channel and needs its Claude Tag record. The current code downloads all of the workspace's channels and searches them in memory.

The channel list request in the Claude Tag API, a beta for Claude Enterprise organizations, can do the lookup directly. Adding `slack_channel_id` to the request makes it find a single channel with no paging. In the Python SDK:

```python
client = anthropic.Anthropic()

channels = client.beta.organization.claude_tag.slack_channels.list(
    slack_workspace_id="T01ABCD2EFG",
    slack_channel_id="C01ABCD2EFG",
)
```

As a query parameter, `slack_channel_id` is Slack's own channel ID, which begins with `C` or `G`. In this mode the API disregards any cursor and any valid `limit`, and the response comes back without a cursor, so the tool has nothing further to fetch.